Three savings ideas are ready for a warehouse inventory agent that runs on the Claude API: cache the system prompt, shorten the outputs and lower effort. Its developer wants to know how much each one contributes, and what to compare each result with.

Each idea is a cost lever and gets its own diff. With one lever per diff, a revert is clean and any change in results points to a single cause. After applying a diff, the developer re-runs the eval covering the traffic class that the lever touches, then reads pass rate and cost per task together.

The comparison point moves forward as levers are kept. Caching, going first, is compared with the baseline. If it stays, the output change is compared with the cached configuration. If the output change is reverted, the effort change is still compared with the cached configuration, since that was the last one kept.